**Q: I have my `IZoomVideoSDK` pointer in a Windows C++ app, but which object actually controls cloud recording?**

In the Zoom Video SDK for Windows, that object is an `IZoomVideoSDKRecordingHelper`, and you obtain it by calling `getRecordingHelper()` on the `IZoomVideoSDK` instance. The cloud recording example in the Zoom plugin from Anthropic's knowledge-work-plugins repository checks the returned pointer for null before using it:

```cpp
m_recordingHelper = m_sdk->getRecordingHelper();
if (!m_recordingHelper) {
    std::cout << "Recording helper not available" << std::endl;
    return false;
}
```

Here `m_sdk` is the stored `IZoomVideoSDK*` and `m_recordingHelper` is an `IZoomVideoSDKRecordingHelper*`. Once the helper is known to be non-null, the example calls methods such as `canStartRecording()` and `startCloudRecording()` on it.